**Interface copy for an editor of Claude Tag Bundle instructions**

An internal web form lets administrators edit a Bundle's instructions through Update Bundle in the Claude Tag API (beta, Claude Enterprise organizations only). Below is proposed wording for each state of the form, with the API rule behind it.

**Under the text box:** "Tabs and line breaks are fine. Your text is saved exactly as typed, up to 10,000 bytes of UTF-8." The API doesn't treat tabs, line feeds, or carriage returns as hidden, and it trims nothing.

**When the box holds only spaces or blank lines:** "This can't be saved. Empty the box completely to remove the instructions." Non-empty text without a visible character draws a `400`. Administrators may expect otherwise, because the instructions of a Slack channel or workspace follow other rules, and blank-looking text clears those.

**When pasted text holds hidden characters:** "The pasted text has characters you can't see. Remove them and try again." Control characters, directional formatting characters, and runs of invisible characters lead to `400`.

**When the text equals the stored value:** show neither of those two warnings. For identical text, the API skips both the visible and the hidden character checks. One changed word brings the checks back.

**After a successful save:** "Saved. Sessions already running continue with the instructions they started with."

**In the help link:** "You won't find this text in a channel's or workspace's settings." Even a read of what applies in a channel omits a Bundle's instructions, so the form shouldn't send people there to confirm a save.